Three regional offices of a home-nursing agency run on three different clouds, and one developer must ship the same shift-handoff summarizer, which reads patient notes, to all of them. He wants to know where Anthropic's health-data safeguards reach.

HIPAA readiness, Anthropic's arrangement for organizations that handle protected health information (PHI), extends beyond the first-party Claude API. On Claude Platform on AWS and on Claude Models on Google Cloud (Anthropic managed), it applies to the eligible features that each platform supports, so a feature must be both eligible and supported there. Claude in Microsoft Foundry is an eligible service when the customer meets the HIPAA readiness requirements for Microsoft Foundry. He should review each platform's requirements separately. Similar-sounding options are excluded: Amazon Bedrock and Claude Models on Google Cloud (Google managed) are partner-operated and not covered, so their own compliance documentation applies.